A marketing operations manager at a large software company wants an example of another big organization using an AI agent tool across many teams before proposing it to her own leadership. HubSpot, an agentic customer platform that helps marketing, sales, and customer service teams drive growth, is one such case. In a Claude customer Q&A, nine HubSpot product and marketing leaders described how their teams were scaling Claude Cowork. The Q&A gives her two headline results to cite: hundreds of marketers using Claude Cowork across HubSpot's marketing organization, and multi-week internal builds compressed to three hours. HubSpot is listed there as a large software company in North America, so she can judge how closely its situation resembles her own.